Prof. Joseph Feller, from University College Cork, and Prof. Rick Dakan, from Ringling College of Art and Design, are the developers of the AI Fluency Framework. A facilitator who is asked where the ideas in their workshop originate can point to this work, since the framework is the basis of Claude Academy's AI Fluency for pK-12 Train the Trainer course.